Missing coding, an approval still pending, a vendor that has not been mapped, or entity Bill Pay accounts that have not been set: each of these can keep a Ramp bill from syncing to QuickBooks or Xero. An accountant who wants the list of unsynced bills, with the blocker named for each one, can ask Claude for it after adding the NumbersGame Ramp plugin from the Claude marketplace.